AWS account admin, Google Cloud project owner, and Azure directory admin and subscription owner: these are the cloud-side admins required to link a cloud account in Anthropic's Verification Portal, by cloud. Their part is to run a short setup in the cloud that grants Anthropic verification access. Microsoft Azure stands out because it calls for two kinds of authority, one over the directory and one over the subscription.